**Decision guide: choosing `keep` for thinking block clearing**

Thinking block clearing (`clear_thinking_20251015`) is a beta context editing strategy on the Claude API, sent with the header `context-management-2025-06-27`. Its `keep` option states how many recent assistant turns retain their `thinking` blocks. The choice weighs prompt cache performance against free space in the context window.

**When cache hits matter most,** keep everything. Thinking blocks that stay in context leave the prompt cache intact, so requests can hit the cache and input token costs fall. The string `"all"` maximizes cache hits. As a Python SDK argument:

```python
context_management={"edits": [{"type": "clear_thinking_20251015", "keep": "all"}]}
```

**When context space matters most,** keep a limited number of turns. The shape is `{"type": "thinking_turns", "value": N}`, and N has to be greater than 0. The price is that the cache is invalidated at the point where blocks are cleared.

```python
context_management={
    "edits": [
        {
            "type": "clear_thinking_20251015",
            "keep": {"type": "thinking_turns", "value": 3},
        }
    ]
}
```

A value of 3 covers the last three assistant turns. The turn in progress is one of the three, and turns containing no thinking blocks use up the count as well.

**When you omit something,** know which omission you made. Leaving out only `keep` yields `{"type": "thinking_turns", "value": 1}` on every model. Leaving out the whole strategy yields the model's own default. On Claude Opus 5.6 (`claude-opus-5-6`) these differ: the model default keeps all prior thinking, while the strategy without `keep` retains one turn.